**What fields come back after I delete a chat?**

*Asked by someone writing a response parser:* I'm typing out a model for the reply from `DELETE /v1/compliance/apps/chats/{claude_chat_id}` on the Claude API. Which fields tell me what was removed and that it worked?

**Answer:** Two fields from the Delete chat compliance endpoint cover that. `claude_chat_id` is a string containing the ID of the Claude chat that was deleted. `type` is a constant string that confirms the deletion, and its default value is `claude_chat_deleted`. Because `type` is optional, your parser should allow for it being absent. The response also carries a deprecated `id` field that repeats the value of `claude_chat_id`; read `claude_chat_id` in your code.